**We tested our Agent Skill on Opus and it did fine. I assume that carries over to our Haiku and Sonnet deployments?**

That assumption isn't safe. How effective an Agent Skill is varies from model to model, so a pass on one tells you only about that one. Require testing on each Claude model your organization uses, whether that is Haiku, Sonnet, Opus, or a mix of them. In your case, run the Skill's evaluation suite (the 3–5 representative queries covering should-trigger, should-not-trigger, and ambiguous cases) on your Haiku and Sonnet deployments too before you approve it for production there.